The user profile response on the Claude API tells a platform whether `data_retention_exemption` is `active`, but it offers no reason when the status is something else. Troubleshooting therefore starts with a conversation. The platform asks the end customer, the customer who applied to Anthropic for zero data retention (ZDR), where the application stands: in review, declined, or still approved. That question precedes the other checks.